Keeping an event stream open while the same script goes on to send a message requires somewhere to hold that stream. With `ant` 2.14.1 or later (Anthropic's Claude API CLI) and `jq` installed, a file descriptor does the job for a Claude Managed Agents session (beta). The script opens it first with process substitution and closes it last:

```sh
exec {stream}< <(ant beta:sessions:events stream --session-id "$SID" --format jsonl)
# pause so it connects, send the kickoff, read events
exec {stream}<&-
```

Between those lines come a short wait for the connection, the kickoff message and the reading of events, in that order. This pattern is called the stream-before-send loop.